A data engineer kicks off a long cleanup job with `claude --bg`, expecting it to run while she works elsewhere. Instead she gets a line she almost dismisses as noise:

```text
Couldn't reach the background service (background service exited before it became reachable (exit code N): <the service's first error line>) — run 'claude daemon status'
```

In Claude Code, the background service is the process that hosts background sessions. This message tells her that the process Claude Code launched for that role quit before it began accepting connections, so her session never opened. The useful part sits inside the parentheses. When the service printed an error on its way out, Claude Code shows the exit code or signal along with the first line the service printed, and that line names what stopped it. She should read it before retrying.